Lucía is writing a Python search service for a museum's catalog notes. She has candidate passages, each with an id and content, and needs a function that gets Claude to put them in a better order.

The Claude Academy course on Claude with Google Cloud's Vertex AI shows the basic structure of such a re-ranker function, which reorders results after hybrid vector and BM25 search:

```python
def reranker_fn(docs, query_text, k):
    joined_docs = "\n".join([
        f"""
<document>
<document_id>{doc["id"]}</document_id>
<document_content>{doc["content"]}</document_content>
</document>
"""
        for doc in docs
    ])
    # Build prompt with user question and documents
    # Send to Claude with JSON response format
    # Parse and return reordered document IDs
```

The function takes the candidate documents, the user's question and `k`, the number of results wanted. It wraps each document's id and content in tags and joins the documents with newlines. The three comments mark what Lucía still writes: building the prompt, sending it to Claude with a JSON response format, and parsing and returning the reordered IDs.